**Beyond the "still working" timer in an observatory scheduler**

Amateur astronomers book telescope time through an agent on Claude Mythos 5.2 that queries sky charts and forecasts. Its developer prints "still working" every thirty seconds, which tells users nothing about the plan.

A real status line can come from progress updates, the beta Claude API feature for short notes that Claude writes between tool calls. Claude Mythos 5.2 writes fewer of them in long tool chains, so Anthropic publishes an example, "Reminding a quiet agent to send progress updates," with two parts:

1. Count the tool-calling steps in which Claude stayed silent.
2. Send a turn-scoped system message that asks Claude for an update.

The count tells the application when a reminder is due, and the message makes the request. With `display: "updates"` and the `thinking-display-updates-2026-08-18` beta, any `thinking` block that has text is an update, which gives the counter a clear signal.